A scanned PDF cannot be analyzed in Anthropic's chat app for financial data, since only regular PDFs with text are supported there. Apart from that restriction, users of the Claude Financial Data Analyst quickstart have several upload options. They can send images, and they can send text or code files in formats such as .csv, .py, .html, .md and .txt, among others.